**We're a company of 12 developers. What would the Claude Team plan cost us, and does everybody get Claude Code?**

Everybody does: Anthropic's Claude Code product page says the Team plan provides Claude Code, its coding product, for every seat. The listed price is $20 per seat per month if billed annually, and the plan is for teams of 2 to 150, so a group of 12 qualifies. Team also comes with self-serve seat management and up to $500 per month in pooled API credits. Three conditions are attached. Usage limits apply, the price shown doesn't include applicable tax, and prices and plans are subject to change at Anthropic's discretion.